A vendor of real-estate listing software sends setup instructions to its usual contact at each brokerage, asking them to connect the brokerage's Claude organization so the brokerage pays for its own usage. Some contacts finish in a minute and others cannot do it. In Linked billing, the beta Claude Platform OAuth feature behind this flow, the approver's role decides who can finish. Whoever approves the app must hold either the Admin role or the Billing role in the Claude organization being linked. Holding that role in some other organization does not cover the one they want to link. The vendor should rewrite the instructions to say that an Admin or Billing member of the brokerage's Claude organization has to carry out the approval, so contacts know whom to forward it to.